Searching the event list for a stop request that was just accepted can turn up nothing in Claude Managed Agents. This happens when every thread of the session is already paused at the cap of its session budget: the platform takes the event without error, leaves it out of the list and changes nothing. Continuing requires raising or removing the budget. The event that behaves this way at the cap is `user.interrupt`.